Two is the ceiling for both 720p subscriptions and share subscriptions in the fail reason table of the Zoom plugin's Windows rendering example for the Video SDK Canvas API. The 720p maximum is reported as code 2, HasSubscribeTwo720P, and the share maximum as code 4, HasSubscribeTwoShare. A separate case covers an app that already holds an HD (1080p/720p) subscription, and it is reported as code 1, HasSubscribe1080POr720P.